The first ground rule of tres-invoice-bill-matching, a skill in the TRES Finance plugin for Claude Code that matches ledger transactions to ERP invoices and bills, is to identify the organization. It tells Claude to begin with `get_viewer` and then report the result to the user as "You're connected to {orgName}.", where `{orgName}` stands for the organization's name. The skill's stated reason is that this makes mistakes recoverable when someone has the wrong token.